Fifteen seconds can pass in a self-hosted Claude Managed Agents session (beta) without any memory sync happening. The worker needs two things before a regular sync: a finished call to a tool running in the sandbox, and enough elapsed time since the previous sync. Any such tool qualifies, including a `read` of an unrelated file, a `bash` command, or a custom tool. The required elapsed time is 15 seconds unless you change it, and 5 seconds is the lowest permitted value. On `EnvironmentWorker` it is `memory_sync_interval` (TypeScript `memorySyncIntervalMs`, Go `MemorySyncInterval`).